**Once Menti generates a deck, am I stuck with it? And can I stop people from seeing each other's answers?**

You are not stuck with the first version. Mentimeter's listing for its Menti plugin for Claude says the interactive slides it creates can be edited and reordered as much as you like. Response visibility is also your decision: after arranging the slides, you choose whether audience responses are visible to everyone or kept private. The reason Mentimeter gives for the private option is to reduce bias.